**Q: Odd one. My agent keeps a running log in an S3 folder I mounted as writable on Amazon Bedrock, and after it tried adding a line the file came back empty. I thought writable meant it acts like a normal disk?**

It doesn't quite. In a Claude Managed Agents sandbox on Amazon Bedrock (beta), an `s3_mount` folder mounted `read_write` lets a tool create, replace and delete files. A tool cannot append to files there or rename them. A save that appends, renames or changes a file in place fails, and it can leave the file empty, which matches what happened to your log.

The fix is to have the tool build the file somewhere else in the sandbox and then copy it into the mounted folder. For your log, that means appending to a copy outside the mount, then copying the whole file in to replace the old one.